To stop the creation of new slide decks in Claude Desktop on 3P (third-party mode) while people keep opening and editing the ones they have, an administrator leaves Artifacts (`artifactsEnabled`) on and turns off "Allow Slides", the key `artifactsSlidesEnabled`. Designs work the same way through "Allow Design", `artifactsDesignEnabled`. Each is a boolean that dates from version 4.16336.0 and permits making new items only while Artifacts is on.